**How long a background command can run in Claude Code**

A development server backgrounded while you work locally in Claude Code, whether from a terminal, the desktop app, or the VS Code extension, isn't cut off for running too long, since no time limit applies there. The same command behaves differently when nobody is attending the session. In a cloud session or a `-p` run, both examples of unattended sessions, Claude Code ends the background command when it reaches its time limit.